`dream.outputs` in the Python SDK contains the entry needed to adopt the result of a completed Claude Managed Agents dream, a research-preview job that reorganizes agent memory. The entry whose `type` is `"memory_store"` carries the `memory_store_id` of the rebuilt store, which then goes into a new session's `resources`:

```python
output_store_id = next(
    output.memory_store_id for output in dream.outputs if output.type == "memory_store"
)

session = client.beta.sessions.create(
    agent=agent_id,
    environment_id=environment_id,
    resources=[
        {"type": "memory_store", "memory_store_id": output_store_id},
    ],
)
```

The rebuilt store can take the place of the input store or be attached alongside it.